**We deliver Claude Code policy from the server rather than with files. Are there known ways a developer ends up outside it?**

Two limits are specific to server-managed settings, the kind delivered from claude.ai or a gateway.

The first is the local cache. Claude Code keeps a cache of server-managed settings on the machine, and a developer's edit to it can apply at startup.

The second is a repository's API key. If a developer runs Claude Code with a Console organization's API key that comes from a repository's settings, they can lose server-managed settings.

To see which managed source a machine selected, run `/status` in the Claude Code CLI and read the `Setting sources` line, where `(remote)` means server-managed settings.